**Questions and answers: asking, acting and buying with Rillet**

Rillet is an agentic ERP (enterprise resource planning system) powered by Claude. These answers follow its Claude Marketplace listing.

**What can a user ask Rillet's agents about?**
The listing names four subjects: revenue, cash, spend and balances. A user poses the question, and agents investigate it.

**Which data do the agents use to investigate?**
They draw on live general ledger data and on source transactions. The general ledger is a company's main set of accounts, and source transactions are the individual records behind its figures. A question about spend, for example, would be investigated against those two kinds of data.

**Is Claude limited to answering questions in Rillet?**
No. Under the heading "Let Claude take action," the listing says that users can create invoices, record payments and amend contracts directly through Claude.

**What limits apply to those actions?**
They take place within existing permissions and controls. That condition covers all three actions, whether the user is creating an invoice, recording a payment or amending a contract.

**Where can Rillet be purchased?**
It is available through Claude Marketplace.

**Can an Anthropic commitment count toward the purchase?**
It can for eligible customers. The listing's wording is: "If you’re eligible, you can put a portion of your Anthropic commitment toward your purchase." It suggests getting in contact to find the right path for the organization.